A team building on Claude's Managed Agents may keep its Agent Skills (packaged instructions and resources) in GitHub. In that case, the skills can be loaded from a repository mounted on the session. A team that prefers to tie skills to the agent itself attaches them in the agent's `skills` array. Both methods are supported in Managed Agents.